Delegation, Description, Discernment, and Diligence all begin with the same letter, and together they are called the 4Ds of the AI Fluency Framework. A teacher who wants to understand what these four mean for their own teaching practice can find that explanation on Claude Academy, where it is one of the learning outcomes of "AI Fluency for educators".